**From "make me a proposal" to a usable request**

A new sales rep at a cybersecurity vendor, Aisha, is about to type "make me a proposal deck" into Claude and stops, because nothing in that line says who the client is or what belongs on the slides.

A good prompt for a sales proposal deck in Claude names the client and the documents to draw from, lists the slides, and gives an approximate slide count. With the Google Drive integration enabled so that Claude can search her files, she writes:

```
I'm building a proposal deck for Larkfield Credit Union. Search my Google Drive for documents with "Larkfield" in the title and pull our standard pricing sheet. Include executive summary, their challenges, our solution, implementation approach, pricing, case study, timeline and next steps. Keep the deck to about seven slides.
```

Claude returns a complete deck, which she revises over several rounds.